**Renaming a `managedMcpServers` entry: policy effects**

Changing `name` on an entry in `managedMcpServers`, the key for org-pushed MCP servers in Claude Desktop on 3P (third-party), affects administrator policy in two ways. If a plugin's server was matched to the entry by name, the entry's `toolPolicy` (its tool approval settings) may stop applying to that server. Separately, a permission policy's rules for the server do not carry over, so they have to be entered again in the Admin Console.